**`json.loads` on accumulated tool input needs a guard (Python)**

`json.loads` converts the string collected from a streamed Claude tool call into usable input, but it raises `json.JSONDecodeError` when the string is malformed. Fine-grained tool streaming, enabled with `eager_input_streaming`, gives no guarantee of valid JSON, so code using the Anthropic Python SDK wraps the call. In this snippet, `tool_inputs` maps block indexes to accumulated strings, and the code runs on `content_block_stop`:

```python
raw_input = tool_inputs[event.index]
try:
    parsed = json.loads(raw_input)
except json.JSONDecodeError:
    print(f"Invalid tool input: {raw_input}")
else:
    print(f"Tool input: {parsed}")
```

The `except` branch works with the raw string, and `parsed` is used only under `else`.